**ZDR access isn't on for us yet. Can I still smoke-test the two new workspaces on the Claude API?**

Yes. You don't need to wait for access to zero data retention (ZDR) to verify routing. Send one request through each workspace: the one for eligible end customers and the one with 30-day retention for ineligible end customers. While access is still off, pick a model that doesn't require data retention for these requests.

Then read the `anthropic-workspace-id` header on each response. Its value should match the ID of the workspace you meant to use. This test checks that requests land in the right workspace; confirming that ZDR access is on is a separate check that comes before you move eligible traffic.